**Typing a reply when Claude offers options to click**

Suppose Claude, while helping to plan a trip, displays several budget ranges and none of them fits. The person can leave the options alone and write an answer in the chat in the normal way. Typing always remains possible in the Claude apps, even when choices or a ranking interface are waiting at the bottom of the chat. Those controls, known as interactive inputs, are an alternative to typing and never an obligation.